`--system-prompt-snapshot off` is a Claude Code option added in 2.1.267. With it, the system prompt is rendered fresh on every request instead of being reused from the prompt recorded for the conversation. It is meant for iterating on prompt text.

```bash
claude --system-prompt-snapshot off
```

Version 2.1.267 also improved prompt-cache stability: subagents, and sessions started with `--system-prompt` or `--append-system-prompt`, now record the system prompt and tool definitions once instead of re-rendering them.